OKX-Global-ATK-Simple, a Claude marketplace plugin that connects read-only to the OKX crypto exchange, includes market screening. It can screen for top movers and for OI anomalies, where OI stands for open interest. The same connector can also track smart-money signals, which come from top traders.